A producer at a small podcast studio records guest interviews over Zoom and asks the studio's freelance programmer for sharper pictures than the current 720p. The programmer is using the `@zoom/rtms` SDK, which receives live meeting media, and needs to know which code gives which picture size.

According to the RTMS SDK quickstart in the partner-built Zoom plugin in anthropics/knowledge-work-plugins, the `resolution` field of `setVideoParams` takes four values: 1 is SD (480p), 2 is HD (720p), 3 is FHD (1080p) and 4 is QHD (1440p). The field expects the code, not the line count, so the quickstart's example value of 2 yields 720p. Changing it to 3 requests 1080p:

```javascript
client.setVideoParams({
  contentType: 3,    // RAW_VIDEO
  codec: 7,          // H.264
  resolution: 3,     // FHD (1080p)
  fps: 25,
  dataOpt: 3         // Single active speaker
});
```

A value of 4 would request 1440p.